**Service account (`svac_...`) status controls its keys**

A service account, identified by an ID beginning with `svac_`, is a non-human identity on Claude Platform, and service account keys act as that identity. Archiving the service account makes its keys stop working. The person who created a key has no such effect on it: if that user is removed from the organization, the service account key continues to work.